SEP-2243, "HTTP Header Standardization for Streamable HTTP Transport", is a Standards Track proposal for the Model Context Protocol, created on 2026-02-04 and now Final. It is preserved as a historical record of the design as accepted. The current MCP specification, at https://modelcontextprotocol.io/specification, holds the authoritative, up-to-date requirements. One change since finalization is that the `HeaderMismatch` error code moved from `-32001` to `-32020`.